The Model Context Protocol ecosystem gets beta versions of the Tier 1 SDKs to test a month and a half before each specification release. The implementation work behind a proposal starts earlier, once that proposal wins acceptance. Tier 1 refers to the MCP SDK tiering policy, which expects those SDKs to have support ready before a release. In SEP-3398, accepted 2026-10-14, the 1.5-month point is named SDK beta.